**What the advisor tool costs a Haiku executor**

Adding the advisor tool (beta on Claude Platform) to a Claude Haiku workload means Haiku remains the executor, the model that carries out the task, while an Opus or Fable model serves as the advisor that supplies strategic guidance. The result is a step up in intelligence. Budget for more than Haiku alone would cost, though less than replacing the executor with a larger model. How much the pairing helps depends on the task, which makes an evaluation on your own workload necessary.